A hotel chain's helpdesk technician, Rosa, gets two tickets on the same morning. A front-office manager says the company's automatic check doesn't appear in her conversations with Claude, and a developer says the one shipped in the company's plugin catalog is silent in his coding sessions. Both laptops haven't been updated for a long while.

The checks are hooks, which run at set points in a session of Claude Desktop on 3P (third-party), and each case has a minimum app version. Hooks in chats require Claude Desktop 1.52386.0 or later. Hooks from a marketplace plugin require 1.32352.0 or later to run in Code sessions.

Rosa compares each laptop's version with the number that applies: 1.52386.0 for the manager's chats, 1.32352.0 for the developer's Code sessions. An update to 1.52386.0 or later satisfies both requirements.